**Reading every page of compliance review notices**

To go through all of Anthropic's notices, make a first request with no cursor, process the notices in `data`, and repeat with the returned cursor until it comes back null. Keep the filters and sort order the same across those requests, because a cursor is valid only for the ones it was issued with. On List Review Notices (`GET /v1/compliance/review/notices`) in the Claude API's beta Compliance API, the opaque cursor arrives in the `next_page` response field and goes back in the `page` query parameter.